Apple Foundation Models and OpenAI SDK compatibility belong to Anthropic's libraries and integrations for Claude. The first is a Swift package for Apple's `LanguageModelSession` API. The second lets code use Claude through the OpenAI SDK surface. Both expose Claude inside another framework's API surface rather than the Messages API directly, and neither is a general-purpose Messages API client.